**Shipping `eager_input_streaming` on Monday. What's the pre-launch checklist?**

Four safeguards, and all are needed. The flag makes the Claude API stream a user-defined tool's input without buffering or validating it, so the client covers these:

1. **Schema check.** Validate the parsed input against the tool's schema before the tool executes.
2. **Stop reason gate.** Execute tools only when `stop_reason == "tool_use"`.
3. **Exception guard.** The SDKs still raise for JSON they can't parse at all. Catch that error specifically, rethrow typed API errors such as `RateLimitError`, and cap retries.
4. **Recovery path.** If you hold the `tool_use` block, skip the tool and send back a `tool_result` with `"is_error": true` so Claude can retry. If the SDK raised before the block completed, there is no `tool_use_id`, so re-issue the request.